However strong the narrative, a required form left out of a proposal scores zero, and evaluators usually have to reject instead of letting the omission pass. The safeguard is to track each requirement, the part of the proposal that answers it, and its current status in a compliance matrix, and to create that matrix ahead of the prose. Claude is told to work in this order by grant-rfp-writer, the grant and RFP writing skill in Anthropic's small-business plugin.